**Q: Reviewing our IdP's access logs. With the default key mode in Claude's Workload Identity Federation, which addresses does Anthropic request?**

Two, in sequence. In `discovery` mode, Anthropic first fetches `/.well-known/openid-configuration`, the OIDC discovery document. It then reads `jwks_uri` from that document and fetches the JWKS, your issuer's public signing keys, from there.

The base of the first URL is `discovery_base` if you set it, and `issuer_url` otherwise. `discovery_base` is optional and exists for issuers whose discovery URL differs from `issuer_url`. It goes in the issuer's `jwks` field:

```json
{ "type": "discovery", "discovery_base": "https://..." }
```